Fewer than 10 results per request is the cap to set with the `limit` parameter when exploring an MCP server's content to prepare evaluation questions, and it applies to all tool call requests. The reason is that certain tools can return enough data to exhaust the context. Exploration should also proceed through small, targeted, incremental calls and use pagination. This advice belongs to step 4, Read-Only Content Inspection, of the evaluation guide in Anthropic's mcp-builder skill (anthropics/skills repository).